**Q: Live deal, just installed the corporate-legal plugin. What should I run first after setup?**

The cold-start-interview skill, which sets up the corporate-legal plugin from Anthropic's claude-for-legal repository, suggests `/corporate-legal:closing-checklist` for anyone with an active deal, saying it "shows immediately where the plugin fits in your workflow." That command reports what is left to close, covering conditions, documents, consents and filings, along with the critical path. For a deal that has just closed, `/corporate-legal:integration-management` handles post-closing integration with a phased workplan, consent tracking and contract assignment at scale. You can also describe what you're working on and let Claude pick a command.